**Only a few requests, yet "too many requests"**

A study app turns two-hour lecture transcripts into revision notes with the Claude API. It sends just a handful of calls each minute, so its developer is puzzled when HTTP 429 responses appear during exam week.

Request count is only one of the per-minute limits. The Claude API returns 429 (`rate_limit_error`) when a client exceeds any of these:

- requests per minute (RPM)
- input tokens per minute (ITPM)
- output tokens per minute (OTPM)

Long transcripts weigh on ITPM and long notes weigh on OTPM, even when RPM is low. To find the exhausted limit, the developer reads the `anthropic-ratelimit-*-remaining` response headers. These 429s are retryable, and `retry-after` gives the seconds to wait. A 429 without `retry-after` can point to a different cause, the usage tier's monthly spend cap, which retries do not clear.